**Filling in missing plugin dependencies in Claude Code**

A Claude Code plugin that lacks a dependency gained several repair routes in April 2026. From version 2.1.116 (April 20, 2026), dependencies available in already-added marketplaces were installed automatically by background plugin auto-update and by `/reload-plugins`. Version 2.1.117 (April 22, 2026) brought two more. Reinstalling no longer ended at the "already installed" message, because `plugin install` went on to install what was missing. Adding a marketplace with `claude plugin marketplace add` also resolved missing dependencies from configured marketplaces.